**Postmortem: a Claude savings shortlist that had to be withdrawn**

**Summary.** A team running Claude on Bedrock circulated a ranked list of cost levers, meaning candidate ways to lower spend, each with a savings ceiling. The list was withdrawn and rebuilt after three faults came to light.

**What went right.** The team sized the applicable levers before editing code, which is the correct order because the sizes determine how the shortlist is ranked.

**Fault 1: availability was assumed.** The top-ranked lever was one the author had used on the first-party Claude API, and it turned out not to be offered on the team's platform. First-party availability cannot be assumed to carry over to Bedrock, Vertex, Foundry, Claude Platform on AWS, or Claude Models on Google Cloud (Anthropic managed). A lever that cannot ship is not worth ranking.

**Fault 2: per-model figures came from memory.** The attempt to fetch Anthropic's Cost Optimization page had failed, and the author filled in remembered numbers. Those figures are meant to come from a freshly fetched copy and be applied to the workload's measured or estimated spend components. After a failed fetch, the affected ceiling should have been carried as a relative bucket such as "medium."

**Fault 3: guesses resembled data.** Ceilings estimated from reading code were formatted exactly like measured ones, so readers could not tell them apart.

**Corrections.**
- Platform support is now checked before sizing. Unsupported levers go under "skipped" together with the availability reason.
- A ceiling that depends on a per-model figure gets a number only when the Cost Optimization page was fetched successfully.
- Estimates and measurements are presented differently, so that neither can be taken for the other.